**How to track down a configuration problem in Claude Code 2.1.326**

Version 2.1.326 of Claude Code, Anthropic's terminal coding tool, added several diagnostics. Work through them in this order.

1. **Read the startup output.** Press Ctrl+O to show hidden startup notices. If you launched with `--tools`, `--allowedTools` or `--disallowedTools`, look for the new warning about an entry that doesn't look like a complete rule, and correct that entry.

2. **Repair broken JSON.** The error for a settings file or a `.mcp.json` file with broken JSON now gives the line and column, so open the file at that position.

3. **Run `/status`.** A new row reports when your provider or an environment variable such as `DISABLE_TELEMETRY` turns features off. You can also try the missing command. If your provider, your sign-in or such a variable has it off, it now tells you why instead of printing "Unknown command".

4. **Check whether MCP servers stopped loading mid-session.** An administrator may have added `managed-mcp.json` while you were working. A message now explains that case.

5. **Inspect your plugins.** Open `/plugin`, or list them from the shell:

```bash
claude plugin list
```

Both show a note when a malformed `plugin.json` field, for example `homepage` or `author`, is ignored.

6. **Run `/doctor`.** It shares findings as it works, and no longer stays silent until the full report.

After a request fails, look at the empty prompt, which now carries a hint about what to do next.